**What goes in the body when creating an RBAC Group, and is there a length limit?**

The body of `POST /v1/organizations/rbac_groups`, the Claude API's beta Create RBAC Group endpoint for Claude Enterprise organizations, has one parameter: `name`. It is a string that gives the group its name, with a minimum length of 1 and a maximum length of 255 characters. An empty string falls below the minimum, and anything past 255 characters exceeds the maximum, so validate names against that range if you generate them in code. A complete body looks like this:

```json
{
  "name": "Engineering"
}
```